**Briefing: the Linux Meeting SDK guide in the Zoom plugin for Claude**

The Zoom plugin is a partner-built Claude plugin for planning, building and debugging Zoom integrations, kept in the GitHub repository anthropics/knowledge-work-plugins. Among its files is a guide titled "Zoom Meeting SDK (Linux)", at `partner-built/zoom-plugin/skills/meeting-sdk/linux/linux.md`. Its subject is embedding Zoom meeting capabilities into Linux applications, for headless meeting bots and server-side integrations.

*What the SDK is for.* The guide describes the Linux SDK as a C++ native SDK with three purposes. Headless meeting bots join meetings without a user interface. Raw media access lets an application capture and send audio and video streams. Server-side automation supports scalable meeting integrations.

*What a team needs first.* The guide asks for a Zoom app with Meeting SDK credentials, meaning a Client ID and a Secret. It recommends Docker, and otherwise calls for a Linux environment running Ubuntu 22+ or CentOS 8/9. The build needs a C++ toolchain of cmake, gcc and g++, along with GLib 2.0, libcurl and pthread. For generating the JWT token used in authentication, the guide sends readers to the zoom-oauth skill.

*How an application runs.* The core workflow in the guide has four steps in a fixed order. InitSDK comes first. AuthSDK follows, using the JWT, and the OnAuthComplete callback marks its completion. JoinMeeting is third, paired with the onInMeeting callback. The last step is subscribing to raw data.